Someone who works in Cowork sessions that run in the cloud may appear in Claude Enterprise Analytics API data to have called connectors while using none, on a single day before December 14, 2026. Most cloud-session connector use is omitted from the tally of different connectors for those dates. Per-connector user counts and unclassified call counts have the same omission. The fields are `distinct_connectors_used_count` in user activity (`cowork_metrics`, `chat_cowork_unified_metrics.sessions`) and `distinct_user_count` and `unclassified_call_count` in connector usage.